A compliance analyst has two weekly controls to test. One passed cleanly last year and carries low risk. The other had a deficiency last year, and the outside audit firm relies on it. She doubts that both deserve the same number of items.

The sox-testing skill from Anthropic's Finance & Accounting plugin (anthropics/knowledge-work-plugins) first sets a SOX sample size by control frequency, recommending 5–15 for a weekly control based on risk. It then adjusts for three factors. On risk level, higher-risk controls require larger samples. On prior year results, controls with prior deficiencies need larger samples. On reliance, controls relied upon by external auditors may need larger samples.

Her second control needs a larger sample because of last year's deficiency. Auditor reliance may add to it, since the skill words that factor as "may need" rather than as a requirement.